Three pieces must be in place before the Claude API will clear old tool results or thinking blocks from a growing transcript. First, the call is made on the SDK's beta namespace, `client.beta.messages.*`. Second, it passes the beta `context-management-2025-06-27`. Third, the clearing strategy is set under `context_management.edits`. Together these switch on context editing, which remains a beta feature.